The solo path of the `/cold-start-interview` skill in Anthropic's claude-for-legal litigation-legal plugin leaves demand-letter practice out of the setup interview. Demand posture, which the skill defines as tone, time limits, marking and signer, is set per matter rather than per practice. For a solo the signer question answers itself, since the lawyer signs, while tone, marking and timing depend on the specific dispute. `/litigation-legal:demand-intake` asks about these points when it drafts.